Can a contract move to the buyer? Does the deal trigger a change-of-control provision, and is consent needed? Could the counterparty terminate and walk away because of the deal? Along with these questions, Claude is told to look for exclusivity or non-compete terms limiting the buyer's business, most-favored-nation (MFN) constraints on pricing, and indemnities or liability exposure that are unusual. Together they form the material contracts checklist of diligence-issue-extraction, a corporate-legal skill in Anthropic's claude-for-legal GitHub repository.